**Q: My signing function returns `bytes`, and I've always dropped the result straight into `extra_headers`. Why does v1 of the Anthropic Python SDK raise an error on it?**

Version 1 of the Anthropic Python SDK no longer accepts `bytes` as a header value. The type annotations never allowed it, but earlier versions let it work at runtime despite the type error. Now it raises an error. Decode the value before you pass it:

```python
# 0.x (worked despite the type error)
client.messages.create(..., extra_headers={"X-Signature": signature_bytes})

# v1
client.messages.create(..., extra_headers={"X-Signature": signature_bytes.decode()})
```

Apply the same `.decode()` to any other header value in your code that starts out as `bytes`.